Engineers with classical API experience already know three steps: describe an interface with a schema, respond when it is called, and hand back the result. Those same steps are what it takes to integrate tool use with the Claude API. The part that is new is the identity of the caller. It is Claude, a language model, and the content of the conversation drives which function it selects.